**I've written out the clicks that trigger the bug. Beyond that, what else does Anthropic's customer-escalation skill want in the reproduction steps?**

The customer-escalation skill, part of Anthropic's customer-support plugin, asks for four more things. Note the environment: browser, OS, account type, feature flags and plan level. Capture the frequency, saying whether the bug is always reproducible, intermittent, or appears only under certain conditions. Include evidence such as screenshots, the exact text of error messages, network logs and console output. Finally, note what has been ruled out. The skill's examples are "Tested in Chrome and Firefox — same behavior" and "Not account-specific — reproduced on test account".